Outage notices at an electric utility are drafted by Claude in Microsoft Foundry, on an Azure subscription where Anthropic has enabled legacy zero data retention (Legacy ZDR). The developer wants to add a second model and expects it to come under the same zero retention automatically.

If that model is one of Anthropic's Covered Models, the expectation may be wrong. Covered Models require 30-day data retention, and the exception is for customers who qualify to use them with zero data retention. Legacy ZDR on the subscription doesn't settle that question, so the utility should ask its Anthropic account team whether it qualifies.

Should the utility run the model on Foundry with 30-day retention, the procedure is in the support article "Data retention practices for Covered Models" (https://support.claude.com/en/articles/15425996-data-retention-practices-for-covered-models). The Claude Console steps are not the ones to use.